On earlier Claude models, thinking could be sized by hand with `budget_tokens`, a mode called extended thinking. Claude Haiku 5.5 works differently, choosing its own amount of thinking while taking direction from an effort level. A Claude API request that sets no effort gets `medium` on this model. Thinking that the model sizes and the effort parameter steers is named adaptive thinking.